**Where a Claude plugin's directory description comes from**

The description on a plugin's listing in Anthropic's directory is text the author includes with the plugin. It should explain the plugin's purpose, its usage, and the data it sends, in 40 words or more outside code blocks. An expense plugin, for example, might state that it sends receipt details and report fields through mcp.example.com. A Claude plugin still loads when this text is missing, but validation stops its submission to the directory. The file that supplies it is the plugin's README.